**How to set up Claude Cowork and write a first skill**

Most people customize Claude Cowork in the order below: connectors and Instructions first, a skill once a task has repeated a few times, and sharing when a teammate asks for the same setup.

1. **Add connectors.** A connector links Claude to a tool you work in. Add one for each tool you want Claude to use and authorize it. You authorize once, and from then on Claude can use that tool in any conversation.

2. **Write your standing rules.** Open Settings and search for "instructions" to find Instructions for Claude, which apply to every task you run. If the results also list a separate field named Global instructions, put your rules for Cowork tasks in that field. A rule such as "Lead with a short summary, then give the detail" fits here.

3. **Do the work normally for a while.** Watch for a task that you have run several times in the same way, such as a weekly status report.

4. **Turn that task into a skill.** A skill is an instruction file that lets Claude repeat one specific kind of task. Run the workflow the way you normally would, and at the end of the work ask Claude to create a skill from it. The built-in skill-creator captures the steps, the templates and the source locations, so the next run takes one prompt.

5. **Share it when asked.** When a teammate wants to set theirs up the same way, share the skill with them.